To inspect the activity of one specific agent in a Claude Managed Agents multiagent session, you look at the unit that holds that agent's work separately from the work of the others. The same kind of unit is produced when a workflow run executes. Managed Agents, which is in beta, calls it a session thread, and each agent in the session works in one of its own.